**An unknown host is refused in a Claude Desktop SSH remote session**

On a Mac or Linux device running Claude Desktop 4.16336.0 or later, a connection to a host whose key isn't on record may be refused by `ssh` without the user ever being asked to trust the key. One cause is that the app's prompt helper couldn't be started, for example because an application allowlist blocks it. The app needs that helper to ask the trust question, so the program to allow is `claude-ssh-askpass`.